A video game studio generates quest dialogue with the Claude API. Each internal tool has its own home-made check that refuses to call Claude unless it runs on the studio network. The checks drift apart, and anyone with a key can skip them.

IP allowlisting, a beta feature of Claude Platform, moves that check to Anthropic's side. An organization admin or owner enters a list of IP ranges in settings, and the single list applies to the whole organization. Whenever a covered request arrives, Anthropic takes its public IP address, compares it with the list, and denies the request if the address isn't allowed. Because the comparison uses the public address, the studio lists the addresses from which its traffic leaves the network. When its infrastructure changes, the studio can also update the list from its own systems through the Admin API.